Every turn of a market-research agent resends the same long instructions and a growing transcript, and its developer is paying for that repeated input again and again. On the Claude API the first thing to try is prompt caching, which bills repeated context as cache reads at their own rate, separate from uncached input.

Anthropic's tests showed large savings. Caching cut cost by a factor of 4.8 to 7.2 on a research agent and by 83% to 86% on a small triage agent. Quality did not drop, and responses came faster.

After turning caching on, the developer confirms it in each response's `usage`. In an agent loop most input tokens should be cache reads. When `cache_read_input_tokens` is small next to `input_tokens` plus `cache_creation_input_tokens`, check that caching is engaged and that the prompt prefix stays identical between requests.